AWS Web Search, a plugin listed in the Claude marketplace, lets Claude narrow a search in two ways. Claude can confine the search to specific domains, or it can confine it to a publication-date window, which is a range of dates within which results were published. The searches use Web Search on Amazon Bedrock AgentCore.